**Decision guide: which checks come before an eval pass?**

A round of eval hill-climbing on a Claude-powered app (`/claude-api hillclimb`) ends in a full pass over every eval case. Several checks precede that pass, and the questions below decide which ones apply. Each of the three technical gates costs one case at most, while the pass they protect costs all of them.

*Is the change a config-surface lever?* This means a model parameter, a tool config, `effort`, or anything else validated server-side at create or call time, as opposed to prompt content. If so, probe the premise with a single case. Confirm that the lever is accepted and, where the response exposes it, that it is echoed back. A loud validation error is the cheap result. The costly one is a runner that degrades the config error into retries or scored zeros and proceeds through the whole set.

*Is any pass about to start?* Then print the resolved scope (case count × reps × model × estimated cost) and hold it against the approved plan. A different case count in the dry run halts the round.

*Will the pass be unattended or expensive?* Send one canary case first and compare its errors and latency with the baseline run's. A degraded profile means holding the pass so the round is not wasted.

*Does the patch touch the harness?* Apart from those three gates, a patch that edits a path listed in `_state.json.harness_paths` causes the next run to stop for `--approve-harness`. Such a round cannot proceed unattended: show the user the diff and wait for their OK.